A toy company spins up a Slack channel for each new product line, and a developer there keeps emailing the organization owner lists of finished channels to clear from Claude by hand in claude.ai. She would script the chore, but only if the scripted result matches what the owner's clicks do.

It matches. Deleting a channel with the Claude Tag API performs the same removal that an organization owner performs in claude.ai: the channel's settings, sessions, and memory are deleted from Claude Tag, and the Slack channel and its messages are untouched. Two conditions apply before she starts. The API is in beta, under the beta header `experimental-claude-tag-2026-10-21`, and only Claude Enterprise organizations can use it. A removal can't be undone, so her script should act only on channels that have been checked first.